The Claude Code install command for macOS, Linux and WSL is the following:

```bash
curl -fsSL https://claude.ai/install.sh | bash
```

Users in a Claude Enterprise organization run it as the first step toward connecting Claude Code to their enterprise account. Windows PowerShell uses a different install command, so this one applies only to the three environments named.